`--cram` is a flag of the `/law-student:study-plan` skill in Anthropic's claude-for-legal repository. It is a user override that forces cram mode even if the exam is more than 4 weeks away. Cram mode is the schedule that the skill otherwise builds when the exam is less than 4 weeks out: 80/20 prioritization of high-yield topics over full coverage, daily MBE volume, and a taper over the last 2-3 days.

```
/law-student:study-plan --cram
```